**Files written by `/heapdump`**

`/heapdump`, the Claude Code command for investigating memory usage, writes two files:

- `<session-id>.heapsnapshot` is a JavaScript heap snapshot. Don't share it or attach it to a public issue.
- `<session-id>-diagnostics.json` is a memory breakdown.

Both files go to `~/Desktop`. If that folder doesn't exist, Claude Code puts them in your home directory instead.